**Q: I can read a compliance review case from Go just fine, but how do I answer it? Do I update the case?**

Answering has a dedicated method, so you don't update the case. In the Anthropic Go SDK, the beta method `client.Beta.Compliance.Review.Cases.Respond` sends a response to a compliance review case by calling POST /v1/compliance/review/cases/{case_id}/respond.

```go
var params anthropic.BetaComplianceReviewCaseRespondParams
reviewCase, err := client.Beta.Compliance.Review.Cases.Respond(ctx, caseID, params)
```

Pass a `context.Context`, the case ID as a string, and an `anthropic.BetaComplianceReviewCaseRespondParams` value, which appears here before its fields are set. The method returns `(*anthropic.BetaComplianceReviewCase, error)`, the same case type that `client.Beta.Compliance.Review.Cases.Get` gives you when you read a case.